The `mcpidrcore` prefix marks four of the ten tools listed for Rapid7 Platform MCP, the Claude marketplace plugin that lets an AI product connect to a user's Rapid7 data. Two of the four names use `get` and two use `list`. Written in full, the identifiers are:

```
mcpidrcore.mcp_idr_core_get_health_metrics
mcpidrcore.mcp_idr_core_get_investigation
mcpidrcore.mcp_idr_core_list_investigation_alerts
mcpidrcore.mcp_idr_core_list_investigations
```

Each one repeats the stem `mcp_idr_core_` after the prefix and the dot.